Explicit state handles under SEP-2567, a Model Context Protocol (MCP) proposal created on 2026-03-11, are server-minted identifiers that the model passes through later calls in place of session-scoped state. The proposal describes three effects. The model decides which state is shared and which is isolated. List endpoints become cacheable across what were previously session boundaries. Agent orchestrators are free to share application state, or not to share it, as needed.